Twelve tools are planned for a greenhouse-monitoring assistant in Go, and writing twelve JSON schemas by hand for Claude looks tedious when a struct already describes each input.

The Anthropic Go SDK expects a tool's input schema as an `anthropic.ToolInputSchemaParam`, and that value can be generated from a struct with the `github.com/invopop/jsonschema` package. A generic helper reflects the struct and copies over `Properties` and `Required`:

```go
type ReadSensorInput struct {
	Zone string `json:"zone" jsonschema_description:"The greenhouse zone to read."`
}

var ReadSensorInputSchema = GenerateSchema[ReadSensorInput]()

func GenerateSchema[T any]() anthropic.ToolInputSchemaParam {
	reflector := jsonschema.Reflector{
		AllowAdditionalProperties: false,
		DoNotReference:            true,
	}
	var v T

	schema := reflector.Reflect(v)

	return anthropic.ToolInputSchemaParam{
		Properties: schema.Properties,
		Required:   schema.Required,
	}
}
```

Each field's description comes from its `jsonschema_description` struct tag. The generated value is then assigned to the `InputSchema` field of the matching `anthropic.ToolParam`, one helper call per tool.